**Carrying a demand's details into a new matter**

A matter that grows out of a demand letter starts with details already captured in the demand intake. Counterparty, type, jurisdiction, initial theory and internal stakeholders are pre-filled, along with `source: demand-letter`, which marks where the matter came from. These values go to the user for review and confirmation. The handoff happens only when the user says yes to the offer to create a matter, and Claude carries it out by triggering `matter-intake`. Those instructions are in `/demand-draft`, the demand-letter drafting skill of the litigation-legal plugin in Anthropic's claude-for-legal repository.